**Q: Our app already depends on zod and the MCP SDK. When I inspected our bundle, it looked as though the TypeScript Agent SDK was adding a second copy of each. Why, and can I avoid it?**

That comes from the entry point you import. The root entry, `@anthropic-ai/claude-agent-sdk`, inlines its own copies of `zod` and `@modelcontextprotocol/sdk`, so a bundle that already includes those libraries carries them twice.

The `/core` entry, `@anthropic-ai/claude-agent-sdk/core`, imports both libraries from your `node_modules` instead, at the version ranges declared in the Agent SDK's `peerDependencies`. A bundle that already has them then carries no second copy.

To use `/core` you need TypeScript Agent SDK v0.3.282 or later, plus TypeScript 5.0 or later for its types. It excludes some exports, such as `getSessionMessages()`, and shouldn't be loaded alongside the root entry in one process.